**Mid-task requests through a turn-scoped system message**

Turn-scoped system messages give an application a way to ask Claude for a progress update while a task is still underway. Progress updates (beta on the Claude API) are brief notes that models such as Claude Opus 5.6 write as `thinking` blocks before tool calls. When an agent has stopped producing them, the application sends this message with a request to report. Anthropic's example "Reminding a quiet agent to send progress updates" demonstrates the technique. Under the default `display` value, `"omitted"`, the update blocks arrive empty, so the application also needs a setting that returns their text.